# Pairing session: four compile errors in Claude Java SDK v3

Two developers have just moved a project from v2 to v3 of the Claude Java SDK, which sends API version `2026-10-21`.

**Ines:** The compiler can't find `MessageParam.builder()`.

**Tomas:** It was removed along with `toBuilder()`. `MessageParam` is now a union with one class per role, and you create it with a factory method:

```java
// v2
MessageParam message = MessageParam.builder()
    .role(MessageParam.Role.USER)
    .content("Hello, Claude")
    .build();

// v3
MessageParam message = MessageParam.ofUser("Hello, Claude");
```

For the other roles there are `ofAssistant` and `ofSystem`.

**Ines:** Next, our token counter calls `addUserMessageOfBlockParams` on the `MessageCountTokensParams` builder.

**Tomas:** Rename it to `addUserMessageOfContentBlockParams`. That name also replaces the beta `addUserMessageOfBetaContentBlockParams`. For assistant turns, `addAssistantMessageOfBlockParams` and `addAssistantMessageOfBetaContentBlockParams` both became `addAssistantMessageOfContentBlockParams`. The builders of `MessageCreateParams`, `StructuredMessageCreateParams` and `BatchCreateParams.Request.Params` got the same renames.

**Ines:** The logger calls `isBlockParams()` on a message's content.

**Tomas:** On the content class, the `BlockParams` piece of the name turned into `ContentBlockParams`, so write `isContentBlockParams()`. Apply the same substitution to `ofBlockParams`, `blockParams()`, `asBlockParams()` and the visitor's `visitBlockParams`. In beta, the piece being replaced is `BetaContentBlockParams`.

**Ines:** The last one is `message._additionalProperties()`. Oddly, `message.role()` on the line above is fine.

**Tomas:** `role()` didn't change. `_additionalProperties()`, `_role()` and `_content()` moved to the class for the role, which you get from `asUser()`, `asAssistant()` or `asSystem()`. For a user message, call `message.asUser()._additionalProperties()`.

**Ines:** What does plain `content()` give me?

**Tomas:** A `MessageContentParam`. In beta you get an `Optional<BetaMessageContentParam>`, because a beta system message can have no content.